**The agent wrote a memory file in my sandbox, more than 15 seconds went by, and the store hasn't changed. What am I missing?**

Elapsed time alone doesn't trigger a sync. `EnvironmentWorker`, in the SDKs for self-hosted Claude Managed Agents (beta), has no sync timer. It looks at the interval after each call to a tool that runs in your sandbox, so while the session runs, that check waits for another such call.

The 15 seconds is the default of `memory_sync_interval` (`memorySyncIntervalMs` in TypeScript, `MemorySyncInterval` in Go), and it is the shortest time allowed between two syncs of the attached memory stores. Deleted files have a separate option: `memory_sync_deletions` (`memorySyncDeletions`, `MemorySyncDeletions`) decides whether files the agent removes locally are removed from the store too.